Redistributing authority, redesigning workflows and trusting intelligent systems with consequential decisions: a company's willingness to do these three things, and not the technology itself, sets the ceiling on its return on investment (ROI) from AI agents, according to one 2026 outlook. The same outlook expected the year to divide enterprises that deployed agents from enterprises that transformed around them. Accenture made both claims in the 2026 State of AI Agents report from Anthropic.